Enterprise plan users on the web could not yet get skills delivered by MCP servers as of November 24, 2026, according to Anthropic's Claude changelog. A second limit in the same entry concerns the Desktop app, which has no support for skills that come from connectors. Both limits belong to the beta that lets servers bring skills along with their tools, named Skills over MCP.